**Why an incident agent rereads the same logs**

Halfway through a long outage investigation, an on-call agent pulls a server log that it already read an hour earlier. Its operator has the API remove stale tool output automatically so that sessions stay manageable, and the repeats began after a move to Claude Sonnet 5.6.

The removal comes from context editing, using the `clear_tool_uses_20250919` strategy, which clears old tool results. Claude 5.5 and earlier models get a warning before the clearing happens. Claude Sonnet 5.6 gets none, so it might fetch the cleared results a second time.

A quieter risk exists as well. Claude Sonnet 5.5 and Claude Sonnet 5.6 can both make up values that were cleared, such as an error count from a log that is gone. The operator should run a long session, let the clearing occur, and confirm that the agent keeps the results it needs.